**`requires re-authorization (token expired)` in older Claude Code versions**

```text
MCP server "<name>" requires re-authorization (token expired)
```

Before v2.1.273, Claude Code showed this one message for four remote MCP failures: an expired sign-in, a rejected credential from a `headersHelper` script, a rejected static `Authorization` header, and an HTTP 403 `insufficient_scope` refusal. In v2.1.273, the `insufficient_scope` case showed the `needs you to sign in again` message. From v2.1.274, it has its own wording, `needs additional permissions`, which names the scope.